An AI automation for a small business needs several things spelled out: its output, its logic step by step, and the tone, boundaries and behavior rules it keeps to. Claude Academy's AI Fluency for Small Businesses course calls defining all of this building with rich Description, one dimension of the 4D Framework (the others are Delegation, Discernment and Diligence). Learners construct three clear kinds to guide the workflow: Product, Process and Performance Descriptions.